**Where can I host a Zoom webhook server?**

The Express.js webhook server example in the partner-built Zoom plugin, part of the `anthropics/knowledge-work-plugins` repository, names four deployment options. On Heroku, you deploy with `git push heroku main`. On AWS, you run an AWS Lambda function behind API Gateway. Vercel or Netlify can host the server as serverless functions. To self-host, the example suggests Nginx, Node.js and Let's Encrypt.

Whichever option you pick, the same example says the endpoint must be a publicly accessible HTTPS URL on a fully qualified domain name, use TLS 1.2+ with a valid certificate from a Certificate Authority, and respond within 3 seconds.